**How is Claude's agentic work isolated on Enterprise? Can the sandbox reach the internet?**

In the unified Claude experience, where chat and Claude Cowork are one product, Claude does agentic work in cloud sessions. Each session runs in its own isolated virtual machine. Network egress, meaning outbound network traffic from that machine, is off by default for Claude Enterprise. Connector credentials are kept outside the sandbox, so they are not stored inside the virtual machine where the work runs. The short answer on internet access is that, with Claude Enterprise's default setting, a session does not have outbound network access.